**Blocking all telemetry destination writes on Claude Platform on AWS**

To stop a principal from using any write route beneath `/v1/organizations/telemetry_destinations` on Claude Platform on AWS, list the denied IAM actions in full. A policy denying `aws-external-anthropic:Create*`, `Update*` or `Delete*` falls short, since adding and removing workspaces on a destination remains allowed under it. The complete deny covers creating, updating, deleting, testing, adding a workspace and removing a workspace: `CreateAccountTelemetryDestination`, `UpdateAccountTelemetryDestination`, `DeleteAccountTelemetryDestination`, `TestAccountTelemetryDestination`, `AddTelemetryDestinationWorkspace` and `RemoveTelemetryDestinationWorkspace`.